# Troubleshooting: Claude Duet is missing context or can't reach my work

These entries apply to the Claude Duet research preview, which is available by waitlist on Pro, Max, and Ultra plans in the US, India, Indonesia, Brazil, and Japan.

**Symptom: it doesn't pick up something I discussed earlier.**
Claude Duet can search past chats so that you don't have to repeat yourself. Check three things.

1. *Where the chat took place.* The search covers your Claude Duet chats and your chats in Claude outside of projects. A chat inside a project is not included.
2. *Whether you deleted it.* Deleting a chat removes it from search.
3. *The setting.* Claude Duet relies on the same **Search and reference chats** setting as Claude. It is in **Settings > Your Claude**, or **Settings > Memory** in the older Settings layout. With the setting off, Claude Duet doesn't search past chats.

**Symptom: it can't find a project or a file on my laptop.**
This is a limit of the preview. Claude Duet can't see all of your projects, and it can't see the files on your computer.

**Symptom: it read my work in Claude but didn't edit it.**
Its access there is read-only: it can read your work in Claude but can't change it.

**Symptom: Slack does less than I expected, or Personal Finance is absent.**
Some connectors, Slack among them, work with limits in Claude Duet. Personal Finance isn't available in it.

**None of these fit.**
Tell Claude Duet in the chat, in plain words, what happened. It passes your report to Anthropic's team.